When the TLS handshake fails while you install Claude Code, the message depends on which tool was downloading. PowerShell words it as `Could not establish trust relationship for the SSL/TLS secure channel` or `Could not create SSL/TLS secure channel`. You may also see `schannel: next InitializeSecurityContext failed` or curl's `curl: (35) TLS connect error`. Remedies include updating system CA certificates, enabling TLS 1.2 in Windows PowerShell 5.1, and checking for proxy or firewall interference. If the text mentions `CRYPT_E_REVOCATION_OFFLINE` or `CRYPT_E_NO_REVOCATION_CHECK`, go to the Windows workaround for blocked revocation checks.